**Q: A machine has a lockout line on our Claude for Manufacturing morning report. I've been reading that as "go and lock it out", not as confirmation that someone already did. Is that the right reading?**

Yes. The `daily-production-report` skill states that a lockout line is an instruction, not a status. On the page and in any summary or message, it tells Claude to write "lock it out". The phrases "it is locked out" and "keep it locked out" are never to be used unless a person or a record says that the machine is locked out. Even when someone or some record does confirm it, the lockout lines stay on the page.